A shop owner opens a model built for a bracket quote and finds a stray solid left over from an earlier job step. Nobody asked for it, and she wants to know how a quoting workflow guards against this.

The claude-for-manufacturing plugin, in the GitHub repository anthropics/claude-plugins-official, handles it in its geometry estimate contract, the format in which `rfq-to-quote` passes a part description to `quote-build`. The cause is a known behavior: the Fusion connector can replay an earlier script into every later call until Fusion restarts, which puts unrequested geometry into the document.

For that reason the contract requires a `document_integrity` object. The bodies and sketches in the document are listed before and after every design step, and the result of that check travels with the estimate, so whoever reads the estimate next can see it.